**Q: A coworker told me `zoomphonecall` and `tel` links for Zoom Phone aren't supported on Android. True?**

Your coworker is right, according to the Phone troubleshooting guide in the Zoom Plugin, a partner-built Claude plugin in the anthropics/knowledge-work-plugins GitHub repository. Under URI launch inconsistencies, the guide reports that the docs explicitly note no Android support for the `zoomphonecall` and `tel` URI schemes, and that the reason is system limitations. Both `tel:` and `zoomphonecall://` appear in the guide's list of valid schemes, alongside `callto:` and `zoomphonesms://`, so the Android limit is a platform caveat to handle for two otherwise valid schemes.